**Reconnected on claude.ai, still missing in the old DM thread**

A grant writer named Joel noticed that his notes connector, the link between Claude and his notes service, needed reconnecting. He fixed it on claude.ai, returned to the Slack DM thread he'd used all afternoon, and asked again. Claude still couldn't reach the service, so he reconnected it twice more.

Repeating the reconnection won't change that thread. A Claude Tag session (Claude working in Slack) loads its connectors when it starts. Existing DM threads keep the set they started with and don't pick up the change.

After connecting or reconnecting a connector on claude.ai, Joel needs to send Claude a new top-level direct message rather than replying in the old thread. The session that message starts loads the connectors on his claude.ai account as they stand now.